**Q: Our monorepo is huge and I only need a few folders when I run `claude --worktree`. Can Claude Code skip the rest? Also, can I still hand `--plugin-dir` several paths at once?**

For the monorepo, use the `worktree.sparsePaths` setting, added in Claude Code 2.1.76. With it, `claude --worktree` checks out only the directories you need by way of git sparse-checkout. As for `--plugin-dir`, passing several paths to one flag is no longer accepted. Version 2.1.76 restricted the flag to a single path in order to support subcommands, so loading from multiple directories means repeating `--plugin-dir` once for each directory.